**Bootstrap settings that Claude Desktop applies without a restart**

`relaunchEnforcementHours`, `configRecheckIntervalMinutes`, the banner, the display name, and the token limit are among the settings that Claude Desktop applies without a restart when a bootstrap server (the organization's per-user configuration endpoint) changes them. The egress allowlist joins this group in version 20.3155.0 or later. In 20.10192.0 or later, a change to `autoModeEnabled` needs no restart, and neither does turning on `artifactsEnabled`, `artifactsDesignEnabled`, or `artifactsSlidesEnabled`. If the same response also changes a setting that needs a restart, a feature that is turned on waits for that restart.